**Three things the Bundle rules and limits settle**

Bundle rules and limits in the Claude Tag API, a beta for Claude Enterprise organizations only, cover three matters: which plugins are eligible to join a Claude Tag Bundle, what rules the entries in its plugin list follow, and what limits apply. A Bundle provides Claude's tools in the Slack channels and workspaces it's attached to, and its plugins add components such as skills, hooks, and MCP servers. The API enforces eligibility by refusing any plugin that doesn't meet the conditions for adding plugins.